Fatima's host script keeps changing a file so that idle Claude Code cloud sessions stay on her servers. She worries that a forgotten script could tie up a session slot for a full day, and she would accept four hours at most.

On the self-hosted runner, the process that executes sessions in a self-hosted environment (public beta on Team and Enterprise plans), that file is set with `--hold-idle-file`. Its companion `--max-hold-min <n>` releases a held session anyway N minutes after it went idle. The default is `1440`, and it requires Claude Code v2.1.311 or later.

```bash
claude self-hosted-runner \
  --environment-secret-file /etc/runner/secret \
  --release-idle-session-min 30 \
  --hold-idle-file /var/run/runner/hold \
  --max-hold-min 240
```

A value at or below `--release-idle-session-min`, the inactivity limit, holds nothing, and `0` turns the hold off. The variable `SELF_HOSTED_RUNNER_MAX_HOLD_MS` takes milliseconds.